# Troubleshooting: every generated slide deck looks like the last one

**Applies to:** products that have Claude Opus 4.8 design slide decks or web UIs.

**What you see.** Decks on unrelated topics come back with a warm off-white background near `#F4F1EA`, serif headlines in Georgia, Fraunces, or Playfair, a few words set in italics, and a terracotta or amber accent. You add "don't use cream" to the prompt. The cream goes away, but the decks now share some other single palette. "Make it clean and minimal" has a similar effect.

**Cause.** The first look is Claude Opus 4.8's default house style, which is consistent across decks and web interfaces. The default is persistent. Generic instructions tend to move the model to a different fixed palette instead of producing variety.

**Fix.** Two approaches work reliably:

1. Specify a concrete alternative design in the prompt.
2. Have the model propose options before it builds anything.

When the complaint is sameness across decks, the second approach is a direct match. It breaks the default, gives users control, and produces meaningfully different directions from run to run. Add this to the prompt:

```text
Before building, propose 4 distinct visual directions tailored to this brief (each as: bg hex / accent hex / typeface — one-line rationale). Ask the user to pick one, then implement only that direction.
```

The user sees four short proposals, each with a background color, an accent color, a typeface, and a one-line reason, and Claude Opus 4.8 builds only the chosen one.

**If you previously relied on `temperature`.** Teams that used the `temperature` parameter for design variety should use the propose-first prompt for that purpose with Claude Opus 4.8.